**What is the Meeting Prep Agent plugin for Claude, and what comes with it?**

Meeting Prep Agent is a plugin listed in the Claude marketplace on claude.com, where its tagline reads "Briefing pack before every client meeting". It includes five components. Three of them produce client material: client-report writes performance reports, client-review prepares a summary for review meetings, and investment-proposal drafts proposals for prospective clients. A fourth, pptx-author, writes a .pptx file to disk for managed-agent sessions that have no Office app open. The last, meeting-prep-agent, builds the briefing pack itself ahead of a client or prospect meeting.